**Skill sharing and Share with groups**

Skill sharing and Share with groups are two independent toggles in Claude's organization skill management, which is available on Team and Enterprise plans. Skill sharing lets users share a skill or plugin with specific colleagues. Share with groups lets them share one with an entire group. In both cases the recipient finds the item in the "Shared with you" section of their skills list. Neither toggle governs additions to the organization library, which the Publishing setting controls.